While Claude Code restructures her thesis analysis scripts, Aiko wants to glance at Claude's plan and then tuck it away. She knows the plan has about a dozen steps, but she can see only a handful. In an earlier session the same keypress seemed to do nothing at all.

Both observations match how the Claude Code task list works. The task list is Claude's to-do checklist for multi-step work, and it fills in sessions that have the task-tracking tools. `Ctrl+T` toggles the view, which displays up to five tasks at a time. When Claude hasn't created any checklist items yet, the toggle has no visible effect.

For the full set, Aiko asks Claude directly in the prompt:

```
show me all tasks
```

Removing them works the same way: she types "clear all tasks".